`mcp_servers` is the optional argument of `anthropic_beta_bedrock_agent`, in the Anthropic Terraform provider, that lists the MCP servers a Claude Managed Agents agent on Amazon Bedrock connects to. The list holds at most 20 servers, and no two entries in the array may share a name. Each server must also be referenced by an `mcp_toolset` in the resource's `tools` argument, because unreferenced servers are rejected.